**Q: Claude Code on Windows keeps hitting the EBADF error when I resume one conversation. IT asked what exactly they should change. What do I tell them?**

Ask them to exclude the folder holding Claude Code's session transcripts from software that scans or intercepts file reads, such as security, encryption or endpoint-management tools. By default, transcripts live under:

```text
%USERPROFILE%\.claude\projects
```

If the `CLAUDE_CONFIG_DIR` variable points Claude Code elsewhere, the transcripts are under the directory it names. When an exclusion isn't possible, they can add Claude Code to that software's allowed applications instead. Resume the session again after either change.

EBADF itself doesn't identify the cause; intercepting software is a likely reason that a transcript opens normally and then fails to read.